**If I upgrade my key to `read:org_audit`, will attestation comments start appearing in the Compliance API's Security posture results?**

They won't. The endpoint returns no comments: every `comment` is `null`, even when the Security posture page shows one for that attestation. The top-level `comments_status` field comes back as one of two values:

- `not_permitted`: the key holds neither `read:compliance_user_data` nor `read:org_audit`, so every `comment` and every `attested_by` is `null`.
- `not_enabled`: the endpoint does not return comments for the organization.

The added scope matters for `attested_by`, which names who attested, but not for comment text. Don't read `not_enabled` with a `null` comment as proof that nobody wrote one.